**Which day's group membership counts in a cost report**

When Claude API cost is filtered by RBAC (role-based access control) group, membership is judged on the UTC day of the usage. Belonging to just one of the listed groups that day is enough, and usage with no group attributed is always excluded. The parameter doing this on `GET /v1/organizations/analytics/cost` is `rbac_group_ids[]`, which accepts a bare group UUID or a tagged `rbac_group_...` ID and is not allowed alongside tag grouping. Get Cost By Dimension is in beta and returns a 400 error to organizations with HIPAA readiness enabled.

```http
GET /v1/organizations/analytics/cost?starting_at=2026-09-01T00:00:00Z&rbac_group_ids[]=<group-uuid>
anthropic-beta: analytics-usage-cost-2026-08-24
```